Kwame has inherited a half-finished fitness coaching app. The handover note says that video classes are "integrated", but he cannot tell whether the meeting runs inside the app or the app merely passes along a link.

That question is the first check in the Meeting SDK Android runbook, part of the partner-built Zoom plugin for Claude. The runbook calls it confirming the integration surface. Kwame should confirm that the app follows a Meeting SDK embed path for Android, meaning the meeting is embedded through Zoom's SDK, rather than using only the REST `join_url`. The runbook's later checks on credentials, lifecycle and events concern that embed path.

He should also find out how the app was built. The runbook notes that wrapper platforms, which it names as Web, React Native and Electron, require extra runtime and bridge checks.